Three questions about a Claude Managed Agents agent can be answered from Terraform. Can the primary thread of its session consult an advisor model? Is the agent able to spawn session threads? May it start workflow runs? The answers sit in the read-only attributes `advisor`, `subagents` and `workflows`, in that order. The Anthropic Terraform provider groups all three under `multiagent.multiagent_20261001` in its `anthropic_beta_agent` data source.